Without writing code or assembling files by hand, a person can teach Claude a workflow by talking it through. They open a new chat, say what they want to create, and respond as Claude interviews them about what the skill should do and what makes good output. Templates, style guides, brand assets, and examples of past work can be uploaded to help. Claude handles the technical structure and produces a file containing the custom Skill. To put it in the Skills list, ready for use, the person uses Save skill on that file.